**`/crm/v3/objects/{type}/{id}` with `GET` and `PATCH`**

`/crm/v3/objects/{type}/{id}` addresses a single record in the HubSpot CRM API. A `GET` on it reads the record and accepts five params: `properties`, `propertiesWithHistory`, `associations`, `archived` and `idProperty`. A `PATCH` on it updates the record, taking a body that holds `properties` and the param `idProperty`. This description comes from the endpoint reference of the hubspot-api skill in Anthropic's claude-tag-plugins repository.

```
GET   /crm/v3/objects/{type}/{id}
PATCH /crm/v3/objects/{type}/{id}    {properties}
```